A desktop note-taking app lets people log in with their Claude accounts, and its developer wants to get fresh proof of identity later without opening the browser again. The token response, however, has no long-lived credential in it, and the code that reads its expiry finds nothing.

Signing in with Claude, currently a Beta Service, returns `refresh_token` only when the sign-in included the `offline_access` scope. A refresh token is what an app trades for new tokens later. Its partner field, `refresh_token_expires_in`, gives the number of seconds until the refresh token expires, and it is left out whenever there is no refresh token.

The developer first turns on **Offline access** on the app's **Permissions** tab, then requests a scope such as `openid offline_access`. The response parser should treat both fields as optional, since sign-ins without `offline_access` carry neither.